**Q: We want to show why a federated token exchange failed. Can we just display `status.detail` and trust what it says, since it comes from Anthropic's API?**

Handle it as caller-supplied free text. In a `platform_federated_authentication` activity from the Claude Compliance API (`GET /v1/compliance/activities`), `status.detail` is a human-readable explanation given when the exchange did not succeed. It may contain values copied verbatim from the header of the token the caller presented, such as `kid` and `alg`, along with error text.

Part of the string can therefore originate with whoever sent the token, even though it reaches you in an Anthropic API response. Give it the same handling as any other outside input when you display or store it. The field is optional and may be null.